**`kubectl -n mcp-tunnel logs job/mcp-tunnel-setup` after an Argo CD failure**

`kubectl -n mcp-tunnel logs job/mcp-tunnel-setup` shows the error behind an Argo CD sync that failed at setup for a Claude Enterprise MCP tunnel. Read it and correct the error first, because the cleanup removes the setup Job and the log goes with it. Then delete what the sync left behind:

```bash
kubectl delete job,sa,role,rolebinding,netpol -n mcp-tunnel \
  --field-selector metadata.name=mcp-tunnel-setup
```

If the install has another name, use it in place of `mcp-tunnel` in both commands.